Ibrahim administers Claude Code for a company that connects through Amazon Bedrock. Newly issued laptops open in a fullscreen interface while older ones use the classic display, and he wants to know why.

Sessions through Amazon Bedrock, Google Cloud's Agent Platform, or Microsoft Foundry, and sessions with telemetry turned off, don't fetch feature flags from Anthropic. When no environment variable, saved `tui` setting, or other earlier rule applies, Claude Code checks these in order:

1. If it has stopped offering the startup dialog (the prompt that proposes the switch) on that machine, it starts in classic.
2. If the machine's first Claude Code launch ran v2.1.239 or later, it starts in fullscreen rendering, a research preview.
3. Otherwise it starts in classic.

Staff on older laptops can switch with `/tui fullscreen`.